**Q: HealthEx found records at a hospital whose password I lost years ago. Is my Claude setup blocked? Also, another portal asked me to consent again, which seemed odd.**

You're not blocked. When setting up the HealthEx connector for Claude, you log in one at a time to the health systems where records were found automatically. If you lack a login or don't want a set of records included, choose Skip Records from this Provider.

The extra consent prompt is expected: each portal asks you to agree that your provider may give HealthEx access. On EPIC sites, the data sets come checked by default, so unselect anything you want left out. You then have to pick a duration, and any timeframe is acceptable.